**Q: Honestly, I don't have opinions on half the things a clinic guide could cover. What happens in `/legal-clinic:build-guide` if I pass on some of them?**

A: They get skipped and marked. The build-guide skill in Anthropic's legal-clinic plugin (claude-for-legal repository) tells Claude to walk through its checklist of guide topics at the start of the interview. That preview shows you what is coming and lets you flag which items you already have strong views on and which you want to think through. Any item you wave off is skipped and noted in the guide as "not specified — skill uses defaults."